**Q: My understanding is that the Zoom Meeting SDK gives me one camera helper that can pan and zoom anybody's camera in the meeting. Correct?**

No, on two counts. The Zoom plugin's Windows Meeting SDK guide describes `IMeetingCameraHelper` as controlling the PTZ (Pan-Tilt-Zoom) cameras of remote participants who have granted permission, so it does not cover everyone. The helper is also obtained for one specific user, by passing that user's ID to `GetMeetingCameraHelper` on the `IMeetingVideoController`.

Check the pointer afterwards. A null result means either that the user doesn't exist or that the user has no controllable camera.

```cpp
unsigned int targetUserId = 12345;
IMeetingCameraHelper* cameraHelper = videoCtrl->GetMeetingCameraHelper(targetUserId);
if (!cameraHelper) {
    // User doesn't exist or doesn't have controllable camera
    return;
}
```